`nda-review`, in the commercial-legal plugin of Anthropic's claude-for-legal repository, specifies what Claude does when an output's destination looks outside the privilege circle, the set of recipients who can see it without the protection being waived. Claude flags the problem and offers three choices: (a) the privileged version for legal only, (b) a sanitized version for the broader channel, or (c) both. The skill tells Claude not to silently apply a privileged header and then help paste the output somewhere that header won't protect it.